**Decision guide: starting a plan or extending one with the Trello connector on Claude**

The Trello connector in the Claude marketplace lets Claude act on Trello through plain-language requests. Two of its listed uses involve putting content into Trello, and the choice between them depends on whether a board exists yet.

**If the ideas exist only in the conversation,** the matching use is capturing and organizing new ideas into an actionable plan. The marketplace example is a request to create a Trello board for a travel plan that the user and Claude have just discussed: "Create a Trello board for the Italy travel plan we just discussed."

**If a board is already in place but may be incomplete,** the matching use is enriching Trello content, which the listing says can be done without having to open the app. Its example has the user ask Claude to review the tasks on a wedding planning board and add anything missing.

**To check whether an object has a write tool,** consult the connector's tool list. It names six write tools: `trelloWriteBoard`, `trelloWriteCard`, `trelloWriteChecklist`, `trelloWriteInbox`, `trelloWriteList` and `trelloWritePlanner`. Boards, cards, checklists, the Inbox, lists and the Planner are therefore covered.

**If the request concerns members or workspaces,** the listed tools are for reading only. The connector has `trelloReadMember` and `trelloReadWorkspace`, and no write counterpart is listed for either one.